A newly appointed chief financial officer at a mid-sized fund has been asked by the partners to pick one or two places where AI could help the finance team first. She has a long list of candidate tasks and no clear way to rank them.

Anthropic's guide "The AI investment firm" names two good places to start in fund finance. One is the month-end close. The other is a shadow net asset value (NAV) calculation, in which the firm works out the fund's NAV itself and checks the result against the NAV from the fund administrator.

The guide ties its approach to the nature of the work: it follows set rules in Excel and gets audited. For that reason, the guide says it suits Claude for Excel, alongside the rest of the Claude for M365 suite, with fund-administration skills.